A DevOps engineer has a personal Claude Code plugin that changes AWS environment values for his deploy scripts. It works on one machine and is refused on another, though the same security mod is active on both.

The difference can come from a conditional pin in sec-default, the mod that refuses a person's plugin writes to certain variables. A cloud's own names (AWS, Google, Azure), including the home variables its sign-in is found by, are pinned only while one of that cloud's provider switches is on or cannot be read. The list lives in `hooks/policy/cloud-variables.ts`. He should check whether an AWS provider switch is on, or unreadable, on the refusing machine. A similar condition applies to Anthropic profiles: the home variables such a profile is found by are pinned only while `ANTHROPIC_BASE_URL` is set or cannot be read.